A team running an incident-response bot wrote a trimming function that deletes old log dumps and earlier reasoning from the message list before each call. It has become tangled, since the two kinds of content need different rules.

Server-side context editing, in beta on the Claude API, offers a separate strategy for each kind. Tool result clearing, `clear_tool_uses_20250919`, removes older tool results such as those log dumps. Thinking block clearing, `clear_thinking_20251015`, manages `thinking` blocks from earlier assistant turns. Each strategy can be configured independently, so the rule for logs doesn't dictate the rule for reasoning.

Both run in the API and are applied before the prompt reaches Claude. The bot keeps its full, unmodified history and doesn't need to sync it with the edited version. The team enables the feature with the beta header `context-management-2025-06-27` and names strategies under `edits` in `context_management`.